# How to Look Up a Policy with Claude Tag in Slack

Suppose a customer asks about data retention, and you want to reply from the written policy instead of from what someone remembers. Claude Tag can search your team's documents from Slack, provided the channel is connected to the place where they are stored.

**1. See what the channel can reach.** Post this message in the channel:

```text
@Claude what can you access from this channel?
```

**2. Look for a "Knowledge and docs" connection.** This is the type of connection that lets Claude Tag search the documents where answers live. Google Drive, Notion and Confluence are examples. Searching any of those sources requires the connection. The exception is a question that can be answered purely from the channel's history, which needs none.

**3. Get a missing connection added.** If the tool that holds the policy isn't connected, ask an admin, who can add a connection that the channel lacks.

**4. Ask in the channel where the question comes up.** Request the document along with the policy:

```text
@Claude what's our policy on data retention, and which doc says so?
```

**5. Open the document.** The clause "and which doc says so?" is there to keep the answer checkable. With the document named, you can open what Claude read and confirm the wording before you respond to the customer.